**Q: My render job crashed and printed nothing. Since `status: "failed"` says it all, may I leave `content` empty in the Claude Messages API result? Or send just a screenshot?**

Neither works. A `tool_result` block with `status: "failed"` needs `content` that is text and isn't empty. The rule is the same one that applies to a result with `is_error: true`, and the two markers mean the same thing: the call has ended with an error. When the process gives you no message, write one yourself from what your application knows:

```json
{ "type": "tool_result", "tool_use_id": "toolu_01", "status": "failed", "content": "The render job crashed and produced no output." }
```

Use only one of the two markers, because a block can't have both `status` and `is_error`. The `status` field comes with async tools, which need no beta header of their own.